`max_tokens` in the Claude API caps a request's total output, counting thinking and response text together. That makes it the hard ceiling on thinking costs. The `effort` parameter works differently: it guides how deeply Claude thinks but promises no specific token count. Choose a `max_tokens` value large enough for both the thinking and the answer. When output hits the cap, the response ends with:

```text
stop_reason: "max_tokens"
```